A QA engineer for a construction cost estimator faces a sprawling test plan. The product gives Claude a token allowance for reasoning, ships on several clouds, and currently has a separate expected-support sheet for each.

Five of those sheets can merge, because five offerings have identical support for extended thinking (`thinking.type: "enabled"` with `budget_tokens`):

- Amazon Bedrock (bedrock-runtime)
- Claude Platform on AWS
- Claude Models on Google Cloud (Anthropic managed)
- Claude Models on Google Cloud (Google managed)
- Microsoft Foundry hosted on Anthropic

Through the Messages API, each has Claude Opus 4.5 and Claude Haiku 4.5 available, with Claude Opus 4.6 and Claude Sonnet 4.6 deprecated. The other Amazon Bedrock offering and Microsoft Foundry hosted on Azure need a different sheet that lists just Claude Haiku 4.5. Extended thinking is deprecated overall, and Claude 4.7 and later models reject it with a 400 error.